**alt+p and option+p in Claude Code**

The alt+p shortcut in Claude Code, Anthropic's terminal coding tool, switches models while a prompt is being written. That key combination applies on Linux and Windows, and the macOS equivalent is option+p. The ability to change models in the middle of writing a prompt was added in version 2.0.65.